`message()` and `message(BookList.class)` are the two retrieval forms on `MessageAccumulator`, the Anthropic Java SDK class that builds a final message from a Claude stream. The no-argument form returns a `Message` and throws unless the stream was read to its end. The form that takes a class is for structured output and returns the typed message; `BookList` stands for the application's own output class.

```java
Message message = accumulator.message();
accumulator.message(BookList.class);
```